**Editing an existing Datadog dashboard or notebook**

Changing one part of a Datadog dashboard or notebook through the API takes three steps: fetch the document, modify it, then send the entire document back. Sending only the changed fields is the wrong approach, because the update call replaces the whole thing. The datadog-api skill in Anthropic's claude-tag-plugins repository flags this full-replace behavior on two endpoints:

```
PUT /api/v1/dashboard/{id}
PUT /api/v1/notebooks/{id}
```